**Questions and Answers: What Happens Inside Claude During an Anthropic API Call**

*What does Claude do with a request once Anthropic receives it?*
The requested model, such as `claude-haiku-4-5`, runs four main stages. Tokenization comes first and splits the text into chunks called tokens. Embedding, contextualization, and generation follow in that order.

*What is an embedding?*
It is a long list of numbers produced for each token. The list represents all possible meanings of the word and can be thought of as a numerical definition.

*If an embedding covers every meaning, how does Claude know which one is intended?*
That is the job of contextualization. Claude looks at the surrounding words and refines each embedding to determine the most likely meaning in context. "Quantum" might denote a discrete unit of physical quantity, quantum mechanics concepts, something subatomic, or quantum computing applications. Contextualization adjusts the numbers so that the appropriate definition stands out.

*When does Claude decide to stop generating?*
The check happens after each token, and it covers three conditions. Generation ends if the max tokens limit given in the request has been reached, if Claude has produced an end-of-sequence token, or if it has encountered a predefined stop phrase.

*What is the difference between an end-of-sequence token and a stop sequence?*
An end-of-sequence token is something Claude generates itself, and it marks a natural ending. A stop sequence is a phrase defined in advance, and generation halts when Claude encounters it. The max tokens limit differs from both because it depends on a token count and not on what the text says.